**Q: I'm on a security team evaluating Claude Enterprise. How is our data protected, and can we monitor usage with tools we already run?**

Anthropic states that data from Enterprise organizations is encrypted in transit and at rest. For visibility, security teams on Enterprise plans can see how Claude is being used in two ways: through audit logs and through a Compliance API. According to Anthropic, the Compliance API works with more than 100 security and compliance tools, including Splunk and CrowdStrike. Anthropic also says it is continuing to harden these protections as Claude takes on longer, more complex work.